**Q: How is Claude supposed to ask me to pick between options, like video models or aspect ratios, when it uses QuickDesign?**

With a picker. When a confirmation gate is a choice between alternatives (model, style, aspect ratio, regenerate vs proceed), the QuickDesign skill in anthropics/claude-plugins-community tells Claude to call the `AskUserQuestion` tool instead of asking in prose. You get a clickable picker with each option's tradeoff visible, and the answer returns in a structured form the agent can route from. Free-form replies are reserved for open-ended approval, such as whether an edited image looks right.

The skill also cites a convention of the tool: a recommended option goes first, with `(Recommended)` appended to its label, as in:

```
1. label: "1080p (Recommended)"
```